"PRIVILEGED AND CONFIDENTIAL — ATTORNEY WORK PRODUCT" is the marking required on an investigation memo produced with Anthropic's Employment Counsel plugin, whether the memo is newly drafted or updated after new data was added. The requirement is the fourth and last numbered instruction of `/employment-legal:investigation-memo`, a skill in the claude-for-legal GitHub repository, and it extends to everything that skill outputs.